A warehouse stock-lookup bot moved from Claude Sonnet 5 to Claude Sonnet 5.6 in a test branch, and its Messages API calls began failing. The bot insists that the model always call its lookup function, switches off reasoning for quick replies, and trims old messages in long chats.

Each habit runs into one of the biggest changes between these two models. On Claude Sonnet 5.6, forced tool use returns an error, so the tool choice must be `auto` or `none`, with an alternative approach replacing `any` or `tool`. Thinking can't be disabled, so the request omits `thinking` or sets its type to `"adaptive"`. Edits to earlier turns also return errors, which means that content before any returned thinking block stays unchanged.

Two further points matter for planning. The default effort falls from `high` to `medium`, and input and output prices match those of Claude Sonnet 5.